**Q: Walk me through registering my product for Linked billing. Where do I click?**

Linked billing (beta) starts with an OAuth app, your product's registration with Anthropic. As an Admin in the Claude Console:

1. Open the OAuth apps page at platform.claude.com/customers/oauth-apps and click **Create**.
2. Type the app's name and its redirect URI, the address in your product where the browser lands after a customer approves.
3. Under **What the app can do**, confirm that **Bill and link to organizations** is selected. It gives the app the `billing:attribution` scope, which lets it bill your customers.
4. Tick **I accept Linked Billing Terms on behalf of** your organization.
5. Click **Continue**.

The next screens ask about authentication, which you can skip and fill in afterward.